`claude_chat_snapshot_deleted` appears in the Claude Compliance API activity feed (`GET /v1/compliance/activities`) when a user deleted or unshared a chat snapshot. Its `claude_chat_snapshot_id` is a required string and is always there. Its `claude_chat_id` is optional and may be null, which differs from `claude_chat_snapshot_created`, where the chat ID is required. Code that parses deletion records has to handle a missing or null chat ID.